**Q: My understanding is that the Deel plugin for Claude only lets you look at payments, and anything like an extra payment or an invoice change has to happen elsewhere. Correct?**

No. Deel's listing in the Claude marketplace mentions tracking payments, but the plugin's tool list also has tools named for adding and creating things. Its payment and adjustment tools include `add_off_cycle_payment_for_contract`, for adding an off-cycle payment to a contract, and `create_invoice_adjustment`, for creating an adjustment to an invoice. Two others are lookups by name: `get_adjustments` and `get_advance_eligibility_check`. The plugin connects Claude to your Deel account, which Deel describes as letting you take action across your global workforce.